**More places to define hooks in Claude Code 2.1.0**

Hooks that apply only during one agent's lifecycle became possible on January 7, 2026, with Claude Code 2.1.0: an agent could declare PreToolUse, PostToolUse and Stop hooks in its own frontmatter. Skills and slash commands could likewise carry hooks in theirs. Plugins, previously limited to command hooks, gained the prompt and agent hook types. One further hook option from that version is written `once: true`.

```yaml
once: true
```